An airport lounge assistant routes travelers' questions through several code paths, and its on-call engineer needs a quick answer to one question: which part of the request broke the prompt cache? The token counts in `usage` show that reads fell, but not where the prefix changed.

Claude API cache diagnostics gives the location, on platforms that offer it. Send a `diagnostics` object with every request, setting `previous_message_id` to `null` first and to the previous response's `id` afterward. When a later turn diverges from the one before, `diagnostics.cache_miss_reason.type` names the place: the model, the system prompt, the tools or the message history.

Two values don't name a location. `previous_message_not_found` and `unavailable` both mean that no comparison was made, so neither tells the engineer anything about which part of the lounge assistant's prompt changed.